Keeping a Zoom RTMS stream open means answering heartbeats on the media WebSocket as well as on the signaling WebSocket, since a connection whose heartbeats go unanswered gets closed. The partner-built Zoom plugin describes the heartbeat protocol this way: the server sends a Keep Alive Request, and the client replies at once, echoing the timestamp it was given.

```javascript
// Immediately respond with msg_type: 13
ws.send(JSON.stringify({msg_type: 13, timestamp: receivedMessage.timestamp}));
```

The incoming request is identified by `msg_type: 12`, and the outgoing Keep Alive Response by `msg_type: 13`.